# Reference: Which OpenTelemetry Package Does What for the Anthropic TypeScript SDK

Four OpenTelemetry packages appear when tracing `@anthropic-ai/sdk`. Knowing the job of each makes the import block easy to reconstruct.

| Package | Imports | Job |
|---|---|---|
| `@opentelemetry/api` | `trace`, `context`, `propagation` | Global registration points |
| `@opentelemetry/sdk-trace` | `TracerProvider`, `SimpleSpanProcessor`, `ConsoleSpanExporter` | Producing spans and printing them to the console |
| `@opentelemetry/context-async-hooks` | `AsyncLocalStorageContextManager` | Letting SDK spans nest under yours |
| `@opentelemetry/core` | `CompositePropagator`, `W3CTraceContextPropagator`, `W3CBaggagePropagator` | Writing trace headers |

**Context manager.** A span records one operation, and spans nest to form a trace. For the SDK's spans to become children of the spans in your service, register the context manager:

```typescript
context.setGlobalContextManager(new AsyncLocalStorageContextManager());
```

**Propagator.** A propagator writes trace information into outgoing request headers. Creating a `TracerProvider` from `@opentelemetry/sdk-trace` leaves the propagator slot empty, while the Anthropic SDK relies on the globally registered one for its `traceparent` and `baggage` headers. Fill the slot with a composite of the two W3C propagators:

```typescript
propagation.setGlobalPropagator(
  new CompositePropagator({
    propagators: [new W3CTraceContextPropagator(), new W3CBaggagePropagator()],
  }),
);
```

**Tracer provider.** It is registered through `trace.setGlobalTracerProvider(provider)`, and that has to happen before the first call that should be traced.

With all three registrations done, the client needs no tracing arguments. `new Anthropic()` is sufficient, and `client.messages.create(...)` then yields spans.